**`error_code` and the shape of a code execution error**

`error_code` names the failure when a call to the Claude API code execution tool returns an error. The field sits in the `content` object of the tool result block, beside a `type` that marks the content as an error. For a Bash call, that type is `bash_code_execution_tool_result_error`, and `tool_use_id` ties the block to the call that failed.

```json
{
  "type": "bash_code_execution_tool_result",
  "tool_use_id": "srvtoolu_01VfmxgZ46TiHbmXgy928hQR",
  "content": {
    "type": "bash_code_execution_tool_result_error",
    "error_code": "unavailable"
  }
}
```